**I'm writing a general agent loop that handles both server tools and my own tools. What's the rule for re-adding a per-turn reminder?**

Re-add it whenever you append a user message. A turn-scoped system message (`clear_at: "next_user_message"`, Claude Messages API beta header `mid-conversation-system-clear-at-2026-08-21`) is cleared by a later user message, not by assistant turns.

- **Server-side tool loop, or a continuation after `pause_turn`:** no user message is added, so the existing reminder keeps rendering.
- **Client-side tool loop:** your `tool_result` blocks travel in a user message, which clears the reminder. Append a new copy after each `tool_result` message and leave the earlier copies in place.

Claude Sonnet 5.5 might ignore a reminder that follows every tool result, so send reminders less often on that model.